The beta named `output-300k-2026-03-24` changes one limit for the Claude Message Batches API, which processes Messages API requests asynchronously at 50% of standard prices: it raises the `max_tokens` cap to 300,000. Java SDK code enables it with `addBeta` on the outer builder of the beta `BatchCreateParams` class.

```java
import com.anthropic.models.beta.messages.batches.BatchCreateParams;

BatchCreateParams params = BatchCreateParams.builder()
    .addBeta("output-300k-2026-03-24")
    .addRequest(request) // a BatchCreateParams.Request built earlier
    .build();
```

The higher cap applies to supported models only. Claude Opus 5.6 and Claude Sonnet 5.6 are excluded, so the request's model needs checking first.